While reading the message stream of his TypeScript deployment bot, Marco spots a strange tool result: `Skill changelog is not in this session's skills allowlist`. The release notes he expected were never written.

That text comes from the Skill tool in the Claude Agent SDK, the tool through which Claude runs Agent Skills (instruction packages stored as `SKILL.md` files). It appears, in the form `Skill <name> is not in this session's skills allowlist`, whenever Claude tries to invoke a skill that the `skills` list on `query()` leaves out.

Marco has two ways forward. He can add the name to the list so that Claude may choose the skill itself:

```typescript
const options = { skills: ["deploy-notes", "changelog"] };
```

Alternatively, he can keep the list unchanged and dispatch the skill himself by sending `/changelog` as the prompt.